**Error rate (30d)**

Error rate (30d) is a topline metric (beta) for a Claude directory server, shown in the developer portal with the most common error types. It is the fraction of the last 30 days' tool calls that either failed at the request level, for example with a 5xx response or a timeout, or returned an MCP tool result with `isError: true`. Tool calls turned away for authentication problems are not counted as errors, but they are included in the total that the rate is measured against.